**Which skill files Code Review can include**

`.claude/skills/<folder>/SKILL.md` is the only kind of file under `.claude/` that Claude Code's Code Review includes from the root `REVIEW.md`. To use guidance from another file under `.claude/`, or from a bundled, personal, or plugin skill, copy it into a file beside `REVIEW.md`. The `SKILL.md` must be committed as a regular text file. If the file, or any folder in its path, is a symbolic link, replace the link with a copy.